**Decision guide: range and bucket width for `tags.claude_apps` groupings**

Grouping by `tags.claude_apps[<key>]` in the Claude Usage and Cost Analytics API includes the tags on chats and sessions. It's part of the beta tag reports (header `analytics-usage-cost-2026-08-24`). The group-by value is the project tag form with `claude_apps` substituted for `claude_project`, and filters change the same way, as in `tags[claude_apps][cost_code][]=CC-4410`. What you combine the grouping with sets the allowed range and `time_bucket_width`.

**Only one `claude_apps` tag.** The limits for grouping by project tag apply unchanged. The longest range is 31 days with `1d` or no bucket width, 3 days with `1h`, and 6 hours with `1m`.

**The tag plus `claude_project_id`.** The bucket width has to be `1d` or left unset. Hourly and per-minute buckets are unavailable for this pair.

**The tag plus any other tag.** A second `claude_apps` tag or a project tag triggers the limits for grouping with another dimension. The range drops to 3 days at most, and `1h` and `1m` aren't supported.

**Counting.** Project tags and `claude_apps` tags share one limit of five tags. Neither kind uses up any of the five dimensions allowed in `group_by`, although `claude_project_id` does.

Untagged usage can also affect how you read the project tag side of a combined report. If an upgrade of a classic project didn't copy its tags, usage under the new `chan_` ID has no tag value until a tag is set there. If the tags were copied, the `chan_` and `claude_proj_` IDs share a value until a tag changes on either.